On Claude Code v2.1.233 and earlier, agent team teammates whose model the prompt left unnamed could get one from a global config setting. The value was an alias like `"sonnet"`, a full model ID, or `null`, which meant following the lead's model; by default nothing was set. That key, `teammateDefaultModel`, and the **Default teammate model** row in `/config` were both taken out in v2.1.234, so the key does nothing on current versions.